Deleting an entry from the **Test users** list of a Sign in with Claude app (beta) takes the person off the roster of those allowed to sign in during testing. It makes no promise about tokens that were issued earlier. Any token that your app already holds for that person might continue to work until it expires, so don't treat the removal as an instant cutoff of their access.